An agent is the strategy to choose over a workflow when you're not sure exactly what task or task parameters you'll give to Claude. In an app built with the Claude API, an agent supplies Claude with a goal and a set of tools and expects Claude to figure out how to complete the goal. A workflow, by contrast, solves a specific problem through a predetermined series of steps.